**Design note: Claude API authentication for three internal workloads**

*Context.* Three workloads need to call the Claude API. A summarization service runs in a Kubernetes cluster that we manage ourselves, and that cluster has no SPIRE installation. A reporting job is registered as a service application in Okta. A batch worker runs on virtual machines where SPIRE Agent, part of the open-source reference implementation of the SPIFFE workload identity standard, is already deployed.

*Decision.* All three will use Workload Identity Federation (WIF), the Claude Platform feature that accepts short-lived identity tokens from a customer's own identity provider. Each workload keeps the identity system that it has today.

*Summarization service.* WIF supports self-managed Kubernetes clusters by way of projected service account tokens. The pods will authenticate with those native tokens, and we will not add SPIRE to this cluster.

*Reporting job.* Its identity lives in Okta, and WIF can federate an Okta service application identity to the Claude API. Okta remains the provider for this job.

*Batch worker.* It will present a JWT-SVID, the signed JSON Web Token that carries its SPIFFE ID. The federation rule, which determines the SPIFFE IDs that match, will set `subject_prefix` to the worker's full SPIFFE ID with no trailing `*`. The rule will also require `audience`, and the worker will request its token with the same value, `https://api.anthropic.com`, so Anthropic rejects SVIDs that were issued for other relying parties. SPIRE Server's `jwt_issuer` setting must match the URL that we register as the federation issuer.